pay-via-agent-wallet is a skill included in Circle Skills, the stablecoin plugin listed in the Claude marketplace on claude.com. Its description says to use it when a user wants to call a paid API, look something up online, search for data, or get prices, odds or stats. More broadly, it applies whenever the user wants to use any paid service with automatic USDC payment.